Finding out what a visa asks for, making an invoice and making a résumé are three things a person can request of Claude through one marketplace plugin. That plugin is Basic Docs, whose listing offers these tasks in addition to filling out government forms like the W-9, the I-9, the USCIS I-130 and N-400, and the U.S. passport application. Its help is stated not to be legal advice.